Caching is available for the Model Context Protocol (MCP) operation that tells a client which versions, capabilities and identity a server has. In the example reply given by specification version 2026-07-28, the result object ends with a `ttlMs` of `3600000` followed by a `cacheScope` of `"public"`, as in this shortened result. The cacheable operation in question is `server/discover`.

```json
{
  "resultType": "complete",
  "supportedVersions": ["2026-07-28"],
  "ttlMs": 3600000,
  "cacheScope": "public"
}
```